**Some rows in my Claude Code resume list show names, and others show a prompt I typed. What decides that? Also, will my branched conversations be merged into the original's row?**

Each row in the session picker takes the first label that exists, in this order:

1. The name you set
2. The AI-generated session title
3. A conversation summary
4. One of your prompts

A row showing a prompt therefore belongs to a session with no name, generated title, or summary.

Branches are not merged into the original's row. A session created with `/branch` or with the `--fork-session` flag is a copy of the conversation that receives its own session ID, and it appears as a separate row in the picker.